**What Go code can do with plugin marketplaces**

With Anthropic's Go SDK, a program can fetch an organization's plugin marketplace, update it, list marketplaces, and run validation on an archive or a repository. There is no marketplace method for creating or deleting one, although organization plugins do have `New` and `Delete` on `client.Beta.Organization.Plugins`. The available operations share the path /v1/organizations/plugin_marketplaces and are named `Get`, `Update`, `List`, `ValidateArchive` and `ValidateRepository`. They are collected in the beta service `client.Beta.Organization.PluginMarketplaces`.

```go
m, err := client.Beta.Organization.PluginMarketplaces.Get(ctx, marketplaceID, getParams)
page, err := client.Beta.Organization.PluginMarketplaces.List(ctx, listParams)
report, err := client.Beta.Organization.PluginMarketplaces.ValidateArchive(ctx, archiveParams)
```